**Checking readiness for a managed Claude app on iPhone and iPad**

Four questions help show whether an organization can deploy managed Claude on Apple mobile devices. Is it on an Enterprise plan? Does it use Microsoft Intune, with admin access to the Microsoft Intune admin center? Are the iPhones and iPads on version 18.0 or later of iOS or iPadOS? Does every intended user hold a Microsoft Intune license? All four answers must be yes, alongside the other setup requirements, before setting up Claude for Intune.